Creating a new bucket from the setup file is the required route for one group of Amazon S3 setups when the default encryption key has changed. Registering the existing bucket a second time is ruled out for them. To see whether your Enterprise Frontier Safeguards (beta) customer-owned storage is in this group, read the names of its IAM roles: it is if they are fixed names like `anthropic-efs-ingest`.